Communications lead Rafael is pitching a major foundation. The slides he got from the Claude app are clean and tidy, yet they look safer than he wants for such a high-stakes meeting. His prompt said nothing about appearance.

In the files it designs, Claude defaults to professional but conservative aesthetics, so a prompt should give specific design direction when visual impact matters. Rafael can address color: "Choose a sophisticated color palette with unexpected combinations that still feel trustworthy." He can address type and hierarchy: "Use premium typography with strong hierarchy—this should look expensive." He can also describe the setting: "Design like you're preparing this for a major foundation's investment committee." Including phrases like "consulting-grade quality" or "portfolio-worthy execution" in the prompt activates higher design standards.